**We're reconstructing a timeline for an old architecture decision. When did the million-token context for Claude Sonnet 4 show up, and was Vertex AI included from day one?**

Vertex AI came two weeks after the first platforms. On August 12, 2025, Anthropic launched beta support for a 1M token context window in Claude Sonnet 4 on the Claude API and Amazon Bedrock. The 1M token context window then became available on Vertex AI on August 26, 2025. One more change landed on August 26, and it was specific to the Claude API: rate limits on the 1M token context window for Claude Sonnet 4 were increased.